**Claude's API seems to offer several ways to surface what happens during thinking. How do I decide between titles, summaries and progress updates?**

Decide by what you want the user to see. Thinking titles, a beta Messages API feature, are short status lines about what Claude is working on. They fit when you stream responses, your users would otherwise wait with no text while Claude thinks, and you want a status line without exposing the reasoning itself.

If the reasoning is what you want on screen, show a summary of the thinking. If you only care about the notes that come between tool calls, use progress updates. For titles, stream the request with `thinking.display` set to `"titles"` and the `thinking-display-titles-2026-12-01` beta header.